**Homework app on Claude Sonnet 5.6: where do my formula hints go?**

*Students type things like "What's 18% of 2,450? Result only." My backend then appends a system message with rounding rules. Any reason not to?*

There is one for this model. On Claude Sonnet 5.6, when a question asks for nothing but a calculation's result, a mid-conversation system message (`role: "system"` in `messages`) placed right after it with instructions or reference text can lead to a wrong answer. The position is valid in the Messages API; the risk is to accuracy. Move the rules into the same user message, ahead of the question:

```json
{"role": "user", "content": "Round to two decimals.\n\nWhat's 18% of 2,450? Result only."}
```